**Asking Claude to forget something in a Claude Desktop on 3P chat**

Whether Claude can remove a memory note on request depends on the version and on the note. From Claude Desktop 20.12914.0, Chat in Claude Desktop on third-party (3P) can delete a note when told to forget it, but only one it is able to update. Some notes are visible yet unchangeable: the user's memory seen from inside a project, and the projects' memory seen from outside one. That read-only visibility comes from projects sharing memory, which is the default as of version 20.10192.0.